**The two parts of a Claude tool definition**

A tool definition for Claude on Amazon Bedrock has two main parts. At the top are the tool's name and description, which help Claude understand when to use the tool. Below them is the actual schema, which describes the function's arguments in detail. In a `get_weather` tool, for example, the name `get_weather` and its description form the top part, and an `inputSchema` that requires `location` forms the bottom part.